**Do Anthropic's cloud-platform packages have to move in step with the core SDK?** We reach Claude through Vertex and Foundry add-on packages in TypeScript, C# and Java, and we're adopting API version `2026-10-21`.

**Answer:** Yes. In those three languages, the companion packages for Bedrock, Vertex, Foundry, AWS and Google Cloud belong in the same upgrade as the core SDK. The targets differ:

- TypeScript: companions go to v1, with `@anthropic-ai/sdk` 1.0.0.
- C#: companions go to 1.0.0, with `Anthropic` 13.0.0.
- Java: companions go to 3.0.0, with `com.anthropic:anthropic-java` 3.0.0.

Skipping one has a cost. TypeScript ends up with a second, older core SDK installed, and an old C# companion can fail when it runs. If you also call a model numbered 4.6 or lower on Amazon Bedrock, keep those calls on today's SDK version.